Working on a trip planner for a tour operator, Omar wants Claude to check seat availability in the company's booking system and also look things up on the web. He is unsure which of these his own code has to execute.

The optional `tools` body parameter of the Claude Messages API (beta `POST /v1/messages`) is an array of definitions of tools that the model may use, and there are two types. Client tools are run by the caller: the response may contain a `tool_use` content block, Omar's code runs the tool with the generated input, and he can optionally send the outcome back in a `tool_result` block. His seat check belongs here. Server tools, such as the web search tool, are the second type. Each server tool has its own behavior, so Omar should not assume the client flow applies to them.